Cache diagnostics belongs after every change to a token-trimming lever on Claude Platform, where it confirms that the cached prefix has survived. The check is needed because these levers interact with the prompt cache and with one another, so each should be judged by its net effect. They can work alongside caching: on an earlier Claude model with caching on, image resizing and tool search further cut the cost of a triage run over 20 bug reports and of a longer variant with 2.6 times the tokens.